**Order of work when a Claude Enterprise MCP tunnel gets a new release**

A new release has to be verified and prepared before it is deployed to a running MCP tunnel in Claude Enterprise. For that reason, an operator who wants a newer release doesn't start with the apply-a-change steps, such as `helm upgrade` or recreating Docker Compose containers. Those steps come second. The starting point, which handles the verification and preparation, is the procedure named "Upgrade to a new release".